Status lines from Claude Code that are not errors, including warnings, notices and hook feedback like a `UserPromptSubmit` hook's block reason, reach a TypeScript Agent SDK application as system messages with the subtype `"informational"`. The text sits in `content` and is meant for plaintext display. One of four values in `level` (`"info"`, `"notice"`, `"suggestion"`, `"warning"`) says at which level to show it. This banner's type name is `SDKInformationalMessage`.

```typescript
import { query } from "@anthropic-ai/claude-agent-sdk";

for await (const message of query({ prompt: "Hello" })) {
  if (message.type === "system" && message.subtype === "informational") {
    console.log(`[${message.level}] ${message.content}`);
  }
}
```